The Claude apps gateway can assign Claude Code plugin marketplaces (plugin catalogs) to user groups through gateway policies, with one policy defined per group. By default, the gateway applies the first policy that matches a user, so the policies should be ordered such that each user hits their own group's policy first. The `extraKnownMarketplaces` maps of different policies don't merge, which means each group's map has to list every marketplace that group needs.